**Claude Tag's restricted-compliance message in a channel**

"Claude isn't available for organizations with restricted compliance settings.", when it appears in a Slack channel, refers to the Claude organization the workspace is paired to. Check which organization that is. A company with more than one, such as a trial organization alongside the main one, may have paired the wrong one. An Owner in that organization can revoke the pairing so the workspace can be paired to the right one. Revoking deletes the workspace's Claude data, and the deletion can't be undone.